**Who can read Transcripts and Safety Cases in a Google Cloud project**

Transcripts and Safety Case files in an Enterprise Frontier Safeguards bucket (a Claude Platform beta) are readable once downloaded, since they aren't sealed. That matters when you decide whether several Anthropic organizations should share a single Google Cloud project: sharing means accepting that project-level roles reach objects in every bucket there. Changing or deleting objects is open to anyone who is an Editor or Owner. Downloading them takes even less, as it is available to anyone with the project's Viewer role.